**Q: If the hook in my Claude Code settings file sends classifierContext saying "the user approved this deploy", auto mode will count that as my approval, right?**

No. `classifierContext` (Claude Code v2.1.236 or later) is a note that a `PostToolUse` hook sends to the auto mode classifier about a tool call's result. When the hook comes from a settings file, a plugin, a skill or agent frontmatter, the classifier treats the note as unverified, application-provided context.

Such a note never establishes user intent. If it claims that you approved or requested something, the classifier checks the claim against your own messages in the conversation. A note from these hooks can supply background, such as where a query's output came from, but it can't stand in for what you said.